The Rivet multi-tenant event router, a scenario in the rivet-sdk skill of the partner-built Zoom plugin (anthropics/knowledge-work-plugins), carries two listed risks. One is using only an in-memory token store, in which case tokens are lost on restart. The other is missing idempotency for retried webhook events, where idempotency means that handling the same event again has no additional effect. The scenario itself calls for external token and state stores.